**Q: My MCP events client always sleeps for `nextPollMs` between polls, which I assumed was mandatory. It takes forever to catch up after downtime. Any way to speed this up?**

Check `hasMore` before sleeping. SEP-3415 (Final, created 2026-10-05), the MCP Events extension, uses that field in the `events/poll` response to say whether more events exist beyond the batch returned. If it is `true`, the client SHOULD poll again immediately with the updated cursor and ignore `nextPollMs`, which drains the backlog. Only when `hasMore` is `false` does the client wait `nextPollMs` before its next poll. A response with `"hasMore": true` and `"nextPollMs": 30000` therefore calls for another request right away, not a 30-second pause. This is the design as accepted; the current MCP specification is authoritative.